# Pre-launch checklist: compaction with kept thinking on Claude Platform

Run through these items before shipping an application that compacts a Claude conversation and still sends thinking blocks from later turns. Those later turns, which follow the compaction block, are called kept turns. Models with preserved thinking verify their thinking blocks against the conversation that produced them.

**Availability**

- [ ] Requests carry the beta header `compact-2026-09-04`.
- [ ] The deployment target is the Claude API, Amazon Bedrock, Claude Platform on AWS, Claude Models on Google Cloud (Google managed) or Microsoft Foundry. The feature is in beta on all five.
- [ ] The model is one of `claude-haiku-5-5`, `claude-sonnet-5-5`, `claude-sonnet-5-6`, `claude-opus-5-5`, `claude-opus-5-6`, `claude-mythos-5-1`, `claude-fable-5-1`, `claude-mythos-5-2` or `claude-fable-5-2`.

**Compaction requests**

- [ ] Each compaction since a thinking block was produced ran on a model with preserved thinking. Checking only the most recent one isn't enough. Sending all compactions to the conversation's own model satisfies this item.
- [ ] The compaction request has the same `system` and `tools` as the requests that produced the kept thinking.

**Requests after the swap**

- [ ] `system` and `tools` remain the same afterward too. The one exception is a tool marked `defer_loading: true` that nothing has referenced.
- [ ] Every kept message goes out exactly as it is stored in history.
- [ ] Messages that were summarized are not sent a second time.
- [ ] The first kept message is the one that came right after the last summarized message, with nothing dropped or inserted between them.
- [ ] That first kept message differs in role from the last summarized message and isn't a mid-conversation `role: "system"` message.